**Q: How is the cowork-plugin-customizer skill meant to figure out what we use for dashboards and metrics?**

That falls under the analytics category of the skill's `search-strategies.md` reference, in Anthropic's knowledge-work-plugins repository. The reference suggests two searches for identifying an organization's analytics tool. One names products: "Datadog" OR "Grafana" OR "Mixpanel". The other uses general terms: "monitoring" OR "observability".

It also names two things to look for: dashboard links and alert configurations. Analytics is one of six tool categories that the reference covers for plugin customization, along with source control, project management, chat, design and CRM.